Subtitle files arrive at a translation agency in messy folders, and the in-house developer wants Claude to sort them with shell commands. She routes some jobs to `claude-haiku-4-5-20251001` and others to `claude-opus-5-6`, and she is hunting for a special URL that handles command requests for each one.

The Claude bash tool covers both jobs, because it is available on every model through the Messages API. Its applicable endpoint is `/v1/messages`, called with the `bash` tool in the request. In the Python SDK:

```python
client = anthropic.Anthropic()

response = client.messages.create(
    model="claude-opus-5-6",
    max_tokens=1024,
    tools=[{"type": "bash_20250124", "name": "bash"}],
    messages=[
        {"role": "user", "content": "List the subtitle files in the current directory."}
    ],
)
```

The bash tool is a client tool. The response's `tool_use` block names a command, the agency's application runs it in a bash session that it owns, and the output returns to Claude in a `tool_result` block.